A device that is away from the agency's network and not routed through its proxy can reach Claude for Government without any tenant allowlist being applied. The proxy is what adds the list, so a request that skips it arrives with no such header and faces no limit. Closing that gap falls to the controls an agency already has for sending managed devices through the appliance. Those controls should accompany tenant restrictions and the `Anthropic-Allowed-Tenant-Ids` header.